**We're on the Claude Team plan and nobody has changed any admin settings. Library publishing is off until an owner enables it, correct?**

No. On the Claude Team plan, publishing skills and plugins to the organization's library is set to Open by default. The library is where a skill or plugin that a member built and published can be found and used by everyone in the organization. Open is one of three publishing settings, alongside Requires review and Off. An owner who wants something other than the default can choose either of those in admin settings on claude.ai.